`inference_geo`, when placed inside the `model` override of an `agent_with_overrides` object in Claude Managed Agents, is applied to the session. Its value is validated against the workspace's `allowed_inference_geos` at session create. The override replaces the agent's `model` object in full, so one that omits `inference_geo` clears the agent's pin. In that case the session follows the workspace's default inference geo.